A tool that collects claude.ai Security posture events and a tool that shows current control results need different permissions in the Compliance API. Collecting events means reading the Activity Feed, which takes a Compliance Access Key with `read:compliance_activities` or `read:org_audit`. Showing current results means calling the results endpoint, and the key for that must hold `read:compliance_org_data` or `read:org_audit`. One tool doing both jobs therefore needs the two narrower scopes together, or `read:org_audit`.